**New to Claude for M365. When does it save notes about me for later chats, and what goes into a note?**

It saves them only when two conditions both hold: you are signed in with a Claude account, and memory is on. The notes go into an on-device database called `claude-memory`, which is scoped to one user. Claude saves them so it can use them in later conversations, and they cover things such as your role, your feedback on Claude's work, and details of your projects. A note can include content from a document Claude read. Each note holds its file name, its text, your user ID, and the time it was last changed.